**Q: None of the breakouts in the Agent SDK workshop quite match what my team does. Am I limited to those, or can I make one for my own scenario?**

You aren't limited to them. The `anthropics/agent-sdk-workshop` repository lets you create a sixth breakout for your own use case, and the recipe `extend/add-a-breakout.md` gives the detailed procedure. A breakout is an agent with its own folder under `02-breakouts/`, containing a `config.py` for its tools and prompt and a `data/` folder for JSON. The short version takes about 5 minutes: copy `extend/_template` into `02-breakouts/` under a new name, edit the config, add your JSON, and run it with `./workshop breakout` followed by the folder name.